# Three kinds of waiting in the Anthropic PHP SDK

A PHP application that calls the Claude API through the Anthropic PHP SDK can spend time waiting in three different places, and each follows its own rule.

## Waiting for a complete response

Non-streaming requests time out after 10 minutes unless told otherwise. The `timeout` request option replaces that default, and its unit is seconds:

```php
use Anthropic\RequestOptions;

// 20 seconds becomes the default for all requests from this client
$client = new Client(requestOptions: RequestOptions::with(timeout: 20));
```

Passing `requestOptions: RequestOptions::with(timeout: 60)` to `$client->messages->create(...)` gives that one request 60 seconds instead.

## Waiting for the next piece of a stream

Streams have a limit on silence. After a stream has started, 5 minutes without any data makes it fail. The `streamIdleTimeout` request option, also in seconds, moves that limit, and it can be set on the client or on a single request just like `timeout`.

## Waiting between attempts

The third wait happens after a failure. With no configuration, the SDK retries up to two times, which makes three attempts in all. The failures that qualify are connection errors, timeouts, 408 Request Timeout, 409 Conflict, 429 Too Many Requests and 5xx server errors, and the `maxRetries` request option changes the count.

Response headers influence this stage in two ways. The `retry-after` header tells the SDK how long to pause before the next attempt; without it, the SDK uses a short exponential backoff. The `x-should-retry` header, whose value is `true` or `false`, overrides the status code in the decision about whether to retry at all.

Because timeouts are among the retried errors, a request that hits its time limit is by default attempted again.